**Q: Could one logged-in user grab the state blob our MCP server issued to somebody else and send it as their own?**

That is the replay or hijacking attack that MCP proposal SEP-2322 (Multi Round-Trip Requests, created 2026-02-03) warns about: an authenticated attacker resends `requestState` originally sent to a different user. `requestState` is the opaque string a server returns with an incomplete response for the client to echo on retry. If it contains any data specific to the original user, two requirements apply. The server MUST cryptographically bind that data to the original user, and it MUST verify that the `requestState` arriving from the client is associated with the currently authenticated user. The SEP records the accepted design, while the current MCP specification is authoritative.